**Write access granted, but a cluster job can only read the folder**

On a Linux machine connected to Claude Science with remote control, you can allow code to change files in a folder and still find that a batch job can't write to it. Neither permission level changes this: not **Read and write** under **File access**, and not a single folder allowed for one chat. The exception covers Slurm batch jobs in the sandbox, which are limited to reading those folders.